**Q: I have a script that picks up the page images produced when Claude Code reads a PDF. It runs after the session ends. Is that timing still safe?**

No, move it earlier. Claude Code 2.1.335 (December 3, 2026) changed the PDF page images from the Read tool, which is the tool Claude Code reads files with. Hooks and scripts should read those images while the Read call, and the `PostToolUse` hooks that the call waits for, are running. They should not read them later.

`PostToolUse` hooks run after a tool has been used. One option is to read the images from a `PostToolUse` hook that the Read call waits for. A script that runs at the end of the session falls outside that window.